Someone who wants to find a gadget or gift through Claude, whoever the recipient and whatever the budget, has a plugin in the Claude marketplace on claude.com that claims to cover this. According to the listing, a person can narrow results by category, brand or use case, set top picks next to each other, pass them along to others, and read recent blog posts from the same site. The plugin, which is added to Claude from that listing, is called Gadget Flow.